**A laptop left in a taxi**

A sales manager loses his Windows laptop, and Tomás on the help desk wonders whether someone who pulls out the drive could read the manager's chats with Claude. He had assumed that the app scrambled its own files.

The company uses Claude Desktop on third-party (3P), which stores its data on the device. The app doesn't encrypt conversations, settings, or the locally applied configuration, apart from the API keys in that configuration. On Windows and Linux, two more items are unencrypted: the user's sign-ins to plugin servers, and secret plugin settings entered in **Code**.

For all of those files, protection at rest depends on the device's full-disk encryption, such as BitLocker or FileVault. Tomás therefore checks whether BitLocker was turned on for that laptop, since the app itself provided no encryption for the conversations.